**Q: E11.3 has a decimal and four characters, so it must be fine to bill, right? I'm checking codes with Claude's ICD-10 connector.**

No, "E11.3" is a category header, just as "E11" is. Category headers are shorter codes that serve only as organizational groupings, and they are not valid for billing. Only fully specified codes with maximum detail are HIPAA-compliant. On length, ICD-10-CM diagnosis codes run from 3 to 7 alphanumeric characters, and ICD-10-PCS inpatient procedure codes always have exactly 7. Falling within the ICD-10-CM range doesn't make a code billable, as "E11.3" shows. The connector's `validate_code` tool will tell you whether a given code is billable or a header.